**What tool set, permission policies and budget constrain**

Choosing a tool set, setting permission policies and fixing a budget (an amount in cents, where "500" equals $5) all put limits on one component that runs on Anthropic's servers and not in the sandbox. That component is the agent loop of Claude Managed Agents, a beta feature. Its placement is deliberate, and session history and vault secrets are held outside the sandbox in the same intentional way.